A launch often needs graphics in more than one format, say a US Letter one-pager, a wide image for LinkedIn and a square one. These can all be requested as one design, with each format laid out as its own artboard on a shared canvas. The feature that does this is Claude Design. It is available from any chat with Claude, and the result appears next to the conversation.